**Questions and answers: similar-looking error types in Managed Agents sessions**

The types below are values of `error.type` on `session.error` events in the Claude API's beta Managed Agents sessions.

**How does `repository_forbidden_error` differ from `repository_not_found_error`?**
Both relay what the repository host said. With the first, the host refused access to the repository. With the second, the host reported that the repository was not found.

**Which error appears for a branch that does not exist?**
That case is `repository_checkout_error`, which means that the requested branch or commit is absent from the repository. A different type, `repository_clone_error`, reports that the repository could not be cloned.

**Does `file_not_found_error` always mean that a File is gone?**
No. It covers two situations: the File behind an image or document no longer exists, or the session cannot access it. Either way, the agent went on without that image or document.

**What if the content could not be read?**
Unreadable content in an image or document produces `media_processing_failed_error`, and the agent went on without it.

**Can the same image be acceptable in one model request and too large in another?**
It can. `image_dimensions_too_large_error` means that an image's width or height is over the limit and the agent continued without the image. The limit is lower on a model request with many images, so the number of images in the request matters as well as the dimensions.

**Where are these errors visible?**
Call `GET /v1/sessions/{session_id}/events` and set the `types[]` query parameter to `session.error` to return only error events.